**I need the Opus and Sonnet model IDs that work with token counting on the Claude API, for a config allowlist.**

Every active model supports token counting on the Claude API. For the Opus family, the supported IDs are `claude-opus-5-6`, `claude-opus-5-5`, `claude-opus-5`, `claude-opus-4-8`, `claude-opus-4-7`, `claude-opus-4-6` and `claude-opus-4-5-20251101`. For Sonnet, they are `claude-sonnet-5-6`, `claude-sonnet-5-5`, `claude-sonnet-5` and `claude-sonnet-4-6`.

Any of these can go in the `model` field of a `messages/count_tokens` request. Counts are not interchangeable across the list: Claude 4.7 and later models use a newer tokenizer that gives approximately 30 percent more tokens for the same text than earlier models, so count against the ID you will actually call.